# Code review: a secret sync script for the self-hosted Agent Proxy

This root script copies a secret onto the VM that runs Claude Code's self-hosted Agent Proxy, which reads it as `file:` material. `fetch_secret`, `is_retryable` and `$PROXY_USER` are the author's own placeholders.

```bash
fetch_secret "$id" > "/run/agent-proxy-secrets/$id" || true
echo "synced $id: $(cat "/run/agent-proxy-secrets/$id")"
```

**The write goes straight to the final path.** The value belongs in a temporary file in the same directory, created under `umask 077` and then moved into place. The result needs mode 600 and the proxy's account as owner, inside a `root:root` directory of mode 755.

**The `echo` logs the secret.** Remove it.

**`|| true` treats all failures alike.** A timeout, or any failure meaning "try again later", must preserve the previous file. Every other failure, a deleted or disabled secret included, must delete it so that a revoked secret is no longer sent.

Suggested rewrite:

```bash
dir=/run/agent-proxy-secrets
install -d -m 755 -o root -g root "$dir"
umask 077
tmp=$(mktemp "$dir/.tmp.XXXXXX")
if fetch_secret "$id" > "$tmp"; then
  chown "$PROXY_USER" "$tmp" && chmod 600 "$tmp" && mv "$tmp" "$dir/$id"
else
  status=$?
  rm -f "$tmp"
  is_retryable "$status" || rm -f "$dir/$id"
fi
```

**The change starts the script from the proxy's unit.** That isn't allowed. The script must be root-owned and have a separate root service that fires at boot ahead of the proxy and afterward on a timer. An old or revoked value may keep being used for one timer interval, or beyond that while retryable failures continue.

**The VM's role can read every secret in the manager.** Signing in as the VM's own identity is correct, but any process on the machine can use that identity. Narrow it to these secrets alone and grant it nothing more.